**Finding the names of agents and sessions Claude can message**

In Claude Code, a message to a subagent, an agent team teammate, or another session is addressed by name. To see which recipients Claude can reach and what each is called, run `/list-agents` or its other name, `/peers`. A session without cross-session messaging enabled doesn't offer the command. On versions before v2.1.239, the listing has no teammate rows and no opening line with the current session's own name.